Investigating a Zoom SDK crash on Android begins with logcat:

```
adb logcat -s ZoomSDK:V
```

If ProGuard is enabled, it may be responsible, and ProGuard/R8 should be disabled for the Zoom classes and interfaces under `us.zoom` by adding these lines to `proguard-rules.pro`:

```
-keep class us.zoom.** { *; }
-keep interface us.zoom.** { *; }
```

Both steps come from "SDK Logs & Troubleshooting", a file in the Zoom plugin within Anthropic's knowledge-work-plugins repository.